**Avoiding stale data in customer personas**

Customer personas built from uploaded files describe the data as it stood on the day of export. Refreshing them that way means exporting and uploading again for every update. A team that keeps interviews in Google Drive, support tickets in Zendesk or feedback in Intercom can skip that cycle by letting Claude read from those tools directly, so the personas draw on current information. The Claude feature that provides this direct access is connectors.